Two of Kwame's matters behaved unexpectedly in this week's batch of check-ins to outside firms. One produced no email at all. The other produced a file but nothing in his Gmail Drafts folder. Kwame, a senior counsel at a retailer, wants an explanation.

Both results follow rules in the oc-status skill of the litigation-legal plugin, from Anthropic's GitHub repository anthropics/claude-for-legal, which drafts status requests to outside counsel. The skill tells Claude to skip matters that had a status update in the last 10 days, since there is no need to re-ping. That covers the first matter, which was updated four days ago.

For the second, `outside_counsel.email` is null in the matter log. A Gmail draft needs an address, so the skill skips the Gmail draft for that matter but still produces the markdown draft.